**`anthropic_beta_organization_webhook` (data source)**

`anthropic_beta_organization_webhook` is a data source in the Anthropic Terraform provider, which is in public beta and is installed from the Terraform Registry with this source address:

```hcl
source = "anthropics/anthropic"
```

The data source represents a webhook endpoint that belongs to the organization rather than to one of its workspaces. Such an endpoint is an HTTPS URL, and it receives a signed request for each event that it subscribes to.